Turning off thinking on the Claude Messages API is not portable across models. Code that sets `thinking.type` to `"disabled"` or `"between_tools"` to skip up-front reasoning fails when it is pointed at a model that always thinks, such as Claude Sonnet 5.6. Low effort has no such gap: it works on models that allow thinking off, like Claude Haiku 5.5, and on models where thinking can't be turned off.